The first request from a podcast analytics tool succeeds and the second is rejected. Written in Go, the tool lets code run by Claude ask for an episode's download counts. The developer returns the counts in a follow-up built from the model, tools and messages alone.

What is missing is the container id. With programmatic tool calling, where a tool sets `AllowedCallers` beside `CodeExecutionTool20260120Param`, the request that follows a pending tool call must pass that id, or the Claude API rejects it. The Anthropic Go SDK takes it through the `OfString` side of the `Container` union:

```go
id := response.Container.ID // "" when the response has none

Container: anthropic.MessageCreateParamsContainerUnion{
    OfString: anthropic.String(id),
},
```

He adds that field to the follow-up's `anthropic.MessageNewParams`. The same request has a second rule: its user message must hold only `tool_result` blocks.